`prompt.py` is the module of the `merchant_agent` package that holds the prompt builders for the merchant agent, the Claude-based back-office agent in Anthropic's anthropics/commerce-agents repository. It splits the prompt between two functions. The first, `build_static_system`, produces the part that is cached. The second, `build_dynamic_context`, produces the part that is fenced and built per request.

```
build_static_system     # cached
build_dynamic_context   # fenced, per request
```